**Self-test: Security posture events in the Compliance API**

These questions concern `GET /v1/compliance/activities`, the Activity Feed of Anthropic's Compliance API. Its Security posture activities report changes to attestations, which are people's recorded statements about an organization's security controls.

**1. A nightly export sends an `activity_types[]` filter listing several types, none related to Security posture. Will attestation changes appear?**

No. A filter that lacks `org_security_control_attestation_updated` blocks them. To read only these activities, send:

```text
activity_types[]=org_security_control_attestation_updated
```

**2. A different service reads the feed with no filter. What must its owners verify?**

Two things. First, the handler lets unrecognized `type` and field values through. Second, late activities get caught: the service needs a 4-hour re-read on every run and a 15-day re-read once a day, because these activities can become queryable after a forward-only reader has moved on.

**3. A new scheduled loop returns an empty `data` array. How do you begin testing it?**

An empty array is a valid response, since the feed holds only changes made after it began recording these activities for the organization. Confirm that the organization has these activities and have someone attest to a control. The test then consists of running the loop until it stores the activity that the attestation produced, and running it again to see that nothing is stored twice.

**4. The security team normalizes events to OCSF. Is there guidance?**

Yes. OCSF is the Open Cybersecurity Schema Framework, and Anthropic covers the mapping in "Map Security posture events to OCSF".